Chainguard isolates each run of its Mythos vulnerability-hunting harness in a separate microVM sandbox, a small virtual machine dedicated to that run. According to its Claude Marketplace listing, the sandbox is built from source on Chainguard OS, has no network egress (outbound network traffic), holds no credentials, and has full audit logging. Chainguard also states that customer source code never leaves its isolated environment, and it calls the approach "Isolation by design."